**Q: I assumed `zip:=10001` in `mcpdo` always sends a number, since `:=` looks like raw JSON. My tool wants a string. Do I need extra quoting?**

No extra quoting is needed. In `tools/call` for `mcpdo`, the experimental MCP client in `@modelcontextprotocol/inspector`, `key:=value` and `--tool-arg` values take their type from the tool's input schema. If `zip` is declared `"type": "string"`, the text goes through as typed, so `zip:=10001` sends `"10001"`.

A property declared `number`, `integer`, `boolean`, `object` or `array` is JSON-parsed instead. When your value doesn't parse to the declared type, `mcpdo` reports a usage error that names the offending key. This typing doesn't apply to an inline JSON object or `--tool-args-json`, which are sent verbatim.